Two separate concerns come up when Claude Code acts for you. The first is whether you get asked before the action happens, and the permission mode of the session settles that. The second is what the action can touch once it is running, and that is governed by the Bash sandbox and any outer isolation boundaries. To change when Claude asks, pick a different permission mode. To limit an action's reach, use the sandbox or isolation.